Getting a Rust program ready for Claude Models on Google Cloud (Anthropic managed), whose SDK client is in beta, takes two crates, each with features turned on:

```bash
cargo add anthropic --features google-cloud
cargo add tokio --features macros,rt-multi-thread
```

Java likewise needs a pair, declared in Gradle or Maven at version 3.27.0: `anthropic-java` and `anthropic-java-google-cloud`, both in the `com.anthropic` group. The Maven form looks like this:

```xml
<dependency>
    <groupId>com.anthropic</groupId>
    <artifactId>anthropic-java</artifactId>
    <version>3.27.0</version>
</dependency>
<dependency>
    <groupId>com.anthropic</groupId>
    <artifactId>anthropic-java-google-cloud</artifactId>
    <version>3.27.0</version>
</dependency>
```